Error handling for a skill version lookup on the Claude API has two groups to cover. The first is the set of general HTTP errors that any method can return. The second is a pair of named codes, both sent with status 400, so the status alone does not tell them apart. For Get Skill Version (`GET /v1/skills/{skill_id}/versions/{version}`), those codes are `organization_on_hold` and `claude_code_key_creator_not_member`.